**Q: My team runs on Dagster+. Is there a way to work with our deployment from inside Claude?**

Yes. Dagster+ MCP is a plugin in the Claude marketplace, and its listing describes its purpose this way: "Investigate issues and take action in your Dagster+ deployment from Claude." The plugin therefore covers two kinds of work. For investigation, it gives Claude access to run logs and Insights so that you can trace failures and spot trends. For action, it lets you materialize assets, launch or rerun work, and create alert policies directly from the conversation. The listing names 24 tools, among them `get_run_logs`, `get_deployment_info` and `launch_job_run`, and it has an "Add to Claude" link.